The JSON object in Step 3 of the plugin-dev AI-Assisted Agent Generation Template is the agent configuration that the template says Claude will return after the generation prompt. It has three fields: `identifier`, which holds the agent name, along with `whenToUse` and `systemPrompt`. With the two long strings abbreviated, the object for a Claude Code plugin agent has this shape:

```json
{
  "identifier": "agent-name",
  "whenToUse": "Use this agent when...",
  "systemPrompt": "You are..."
}
```